To be notified when a scheduled deployment's run on a self-hosted Claude Managed Agents server fails to start a session, set up two things in order. Export the server's metrics to Prometheus, and then load an alert rule from the release archive's `monitoring/prometheus-alerts.yaml`. The rule is named `CMAScheduledRunsMissed`. After it fires, the server's log points to the scheduled deployment in question through `deployment_id`.